**Q: Python MCP client. How do I see which prompts the server has?**

Call `list_prompts()` on your client session and read the `prompts` attribute of what comes back. In a Python Model Context Protocol (MCP) client, the method looks like this:

```python
async def list_prompts(self) -> list[types.Prompt]:
    result = await self.session().list_prompts()
    return result.prompts
```

The session call is asynchronous, so it needs `await`. The value it yields is a result object rather than the list itself, which is why the method returns `result.prompts`. Callers then receive a `list[types.Prompt]` covering the prompts available from the MCP server, each one a set of user and assistant messages that the client can request.